Is the company we want to buy expensive or a bargain next to its rivals? A corporate development lead asks this and finds that a single average tells her little. The comps-analysis skill in Anthropic's financial-services repository recommends quartile analysis instead of relying on just the mean or median. In its reading, the 75th percentile is where "premium" companies trade, the median represents typical market valuation, and the 25th percentile is "discount" territory. The skill says this helps answer the question "Is our target company trading rich or cheap vs. peers?" The lead places her target's EV/EBITDA beside those three statistics for the peer group: near the 75th percentile it trades at a premium, and near the 25th it trades at a discount.